**From a list of labels to one percentage**

After Claude has judged every answer in an eval, the result is a list of 'correct' and 'incorrect' strings that has to become a single number. The Python list `grades` comes from calling `grade_completion(output, question["golden_answer"])`, a function returning Claude's label, on each output and question pair. Counting the 'correct' entries, dividing by the total and multiplying by 100 gives the figure:

```python
grades.count('correct') / len(grades) * 100
```

"Building evals", a Claude Cookbook recipe dated March 3, 2024, prints this value as the eval's score.